Priya splits her week between two client engagements and keeps a spreadsheet of which Claude Code sessions belonged to which, so that usage can be sorted out later. Claude Code's `/project` command makes the spreadsheet unnecessary: it reports the current session's usage under a claude.ai Project, so her organization's usage reports group it there.

She runs the command with the Project's address or its ID:

```text
/project https://claude.ai/project/4b1d7e2a-9c3f-4e8a-b6d1-2f5a7c9e0b13
```

To see which Project the session is using at the moment, she runs `/project` with nothing after it.

The command needs Claude Code v2.1.345 or later, feature-flag fetching, and a session that can send a Project: a claude.ai account sign-in, the Anthropic API used directly, not a cloud session, and `CLAUDE_CODE_ATTRIBUTION_HEADER` not set to `0`. It is available on Enterprise plans, depending on the organization's data and compliance setup.